Priya runs the platform team at a logistics company, and she wants her company's Claude agent setup kept in version control and reviewed like the rest of its infrastructure. The Anthropic Terraform provider is built for that: it manages an Anthropic organization and its Claude Managed Agents resources as code.

Before she commits to it, she needs to know its status. The provider is in public beta and is pre-release software, provided under the customer's agreement with Anthropic, such as the Commercial Terms of Service, and the Beta Services section of the Service Specific Terms. Anthropic warns that as development continues there may be breaking changes that require updates to a configuration, so Priya should expect to revise her files from time to time. Suggestions, bug reports and feature requests go to the issue tracker of the `anthropics/terraform-provider-anthropic` GitHub repository.